A cooking assistant on a kitchen display reads out Claude's instructions step by step. When the cook taps "Stop", the Rust developer currently sets a flag and keeps reading events until the end, throwing each one away.

Reading to the end isn't necessary. The Anthropic Rust SDK, which is in beta, cancels a stream when the code drops it:

```rust
let mut stream = client.messages().create_stream(params).accumulate().await?;
while let Some(event) = stream.try_next().await? {
    if stop_tapped() {
        break;
    }
    if let Some(text) = event.text_delta() {
        print!("{text}");
    }
}
drop(stream);
```

Here `stop_tapped()` is the app's own check, and `drop` is Rust's standard function. The rule extends beyond streaming: any other request that hasn't finished, such as a pending `client.messages().create(params)` call, is also cancelled by dropping it.